**Q: Just turned on async tools in Claude Managed Agents. Will the SDK's session tool runner now execute my custom tools in parallel automatically?**

Not by itself. The session tool runner, the helper in the Python, TypeScript and Go SDKs that executes custom tool calls for your application, runs calls one at a time. To let several proceed together, raise `max_concurrent_calls`.

That setting matters with async tools, where the session can stay `running` while calls are outstanding, and with subagents, whose calls the runner also serves. Raise it only if your tools can overlap. If they can't run at the same moment, leave it alone and keep the one-at-a-time behavior.